A wholesale bakery's ordering portal groups Anthropic access events by profile in an admin table. The developer wonders whether the hash check would notice if that column were edited, since the value is absent from many events anyway.

It would, under one condition. The column is `user_profile_id`, the optional field of leaf version `0x02` in Claude Platform's Access Transparency transparency log (beta, Compliance API). A leaf is the hashed record of an event, and verification compares a rebuilt leaf's hash with an inclusion proof.

Removing the field from a served event, adding it, or changing it makes the event fail, whichever leaf the log holds. A removed or changed value no longer reproduces the stored `0x02` leaf. An added value restricts the rebuild to `0x02` and produces JSON that the stored leaf lacks.

The condition is that the verifier rebuilds a leaf version containing the field, so the bakery's checker must support `0x02`.